**`user.interrupt` paired with `user.message` in one request**

`user.interrupt` halts a Claude Managed Agents (beta) agent that is working, and a `user.message` placed after it supplies the new direction. Both events fit in a single `events` list, with the interrupt first, as this Python example shows:

```python
client.beta.sessions.events.send(
    session.id,
    events=[
        {"type": "user.interrupt"},
        {
            "type": "user.message",
            "content": [
                {"type": "text", "text": "Instead, review the failing test first."},
            ],
        },
    ],
)
```

The method returns once the two events are queued. Its return doesn't show that the agent has already stopped.